A data analyst at a logistics firm wants to load every call, voicemail, text and fax record from the company's Zoom phone system into one warehouse table. The app she inherited only holds the permission for viewing one's own phone information.

That permission is `phone:read`, and the Zoom plugin's Classic OAuth Scopes reference (in Anthropic's knowledge-work-plugins repository) does not list the account-wide APIs under it. They appear under `phone:read:admin`, the scope described as "View all users' phone information". The APIs in question are Get account's call logs, Get account's call history, List call logs, Get call recordings, Get recording by call ID, Get account voicemails, Get account's SMS sessions and Get account's fax logs. A scope is a named permission associated with specific APIs, so of the two read scopes, her app should request `phone:read:admin` for this job.